HTTP status 409 is what an update to a memory fails with when a condition attached to that update is not met. With the Anthropic Terraform provider, updates carry no condition unless the configuration adds one, so attaching it is a choice. The place to set it on the `anthropic_beta_memory` resource, which manages a text document in a memory store, is the optional `precondition` attribute.